# Troubleshooting: List Service Accounts (Claude API, beta organization API)

This entry covers two problems with `GET /v1/organizations/service_accounts`.

**An Admin API key does not work.** The reference call looks like this:

```bash
curl https://api.anthropic.com/v1/organizations/service_accounts \
    -H 'anthropic-version: 2026-10-21' \
    -H "Authorization: Bearer $ANTHROPIC_API_KEY"
```

The variable name `ANTHROPIC_API_KEY` can suggest that an API key belongs there. This endpoint does not accept Admin API keys, though. The bearer value must be an OAuth access token scoped to `org:admin`. Get one with `ant auth login --scope org:admin`, or through a workload identity federation rule, and put that token in the variable. The other headers are not the missing piece: `anthropic-version` (a string) and `anthropic-beta` (an array of AnthropicBeta values) are both optional.

**A service account is missing from the list.** Check first whether it was archived. Archived service accounts are omitted unless the request asks for them, because the boolean query parameter `include_archived` is false by default. Retry with it switched on:

```bash
curl "https://api.anthropic.com/v1/organizations/service_accounts?include_archived=true" \
    -H 'anthropic-version: 2026-10-21' \
    -H "Authorization: Bearer $ANTHROPIC_API_KEY"
```

An older account can also be absent simply because it falls on a later page. Results run from newest to oldest by creation time, and a page holds 20 entries by default. A `next_page` value other than null shows that more results are waiting, and sending it as `page` fetches them.